What `connection from a non-loopback address` means in an MCP tunnel proxy's log depends on how the Claude Enterprise tunnel stack is deployed. On Helm, something other than the pod's tunnel client connected to the proxy. Confirm that `networkPolicy.ingress.enabled` is `true` and that your cluster's network plugin enforces NetworkPolicy. On Docker Compose, the warning is logged for each request and is expected when `peer_addr` is the address of the `tunnel-client` container.